**Keeping Claude Enterprise inference in the US without assistance**

An organization that wants its Claude inference to stay in the US can arrange this on its own, provided it is a Claude Enterprise organization on a usage-based plan. The control for doing so is self-serve, and Anthropic has released it to general availability. Its name is US-only inference.